**`BetaWorkLeaseState`**

`BetaWorkLeaseState` is an object in the Claude API's beta Environments reference that describes a work item's lease as the server holds it. It has four fields:

```
last_heartbeat: string or null
lease_extended: boolean
state: "queued" or "starting" or "active" or 2 more
ttl_seconds: number
```

`last_heartbeat` is the RFC 3339 timestamp of the stored heartbeat, or null if there has been none. `state` is the work item's current state, and `ttl_seconds` is the TTL (time to live) of the lease.